`ppc-agency-handoff` is an agent skill in the Automations.app plugin PPC & Paid Media Skills, available through the Claude marketplace. The listing states that it prepares a PPC (pay-per-click) handoff, and that the handoff can be an agency one or an in-house one. Four things are covered: permission, ownership, quality controls and decision history.